**My understanding is that Anthropic's algorithmic-art skill treats my prompt as a starting point and not a strict spec. Is that accurate?**

That is accurate. The `algorithmic-art` skill in `anthropics/skills` describes what Claude receives as subtle input or instructions from the user that should be taken into account and used as a foundation, adding that "it should not constrain creative freedom." From that foundation, Claude is told to create an algorithmic philosophy, the skill's name for a generative aesthetic movement.

The philosophy is then expressed in code. The skill specifies the balance for those p5.js sketches as "90% algorithmic generation, 10% essential parameters," so most of a piece is meant to come from the algorithm, with a small share left to essential parameters.